# How to Reach the Connector Observability Dashboard in Claude

Connectors for Claude are built on the Model Context Protocol (MCP). Once a connector is published in Claude's directory, its owner has a dashboard that reports how it performs across Claude product surfaces, for use in monitoring, debugging and improving it. The steps below follow the conditions Anthropic gave when the dashboard launched on June 8, 2026.

**1. Get the connector into the directory.** The dashboard covers published connectors. A developer whose MCP server is not yet listed can submit it to the directory directly in Claude, an option that arrived with the June 8, 2026 announcement.

**2. Check the plan.** The organization has to be on a Team plan or an Enterprise plan.

**3. Check the role.** Admin or Owner access is required on either plan.

**4. On Enterprise, consider delegation.** An Enterprise Owner can also extend access to someone else through a custom role. That role needs one of two permissions: Directory management or Libraries. Anthropic describes this route for Enterprise only, and it names Owners as the people who delegate.

**5. Open the dashboard.** In Claude, go to Organization settings and look under Directory.

The feature entered public beta on June 8, 2026, so these steps describe the beta as it was announced on that date.